Before loading employees' Claude Academy course progress into the company warehouse, data analyst Aiko has to design a table, and she needs to know which columns each record will supply.

Her source is List Academy Enrollments (`GET /v1/organizations/academy/enrollments`), a beta Claude API endpoint for Claude Enterprise organizations only, called with an Admin API key that has the `read:academy` scope. It is not offered to Claude Platform (Claude Console) organizations or those with HIPAA readiness enabled. Every object in the response's `data` array has nine fields: `id`, `actor`, `badge_issued_at`, `course_id`, `course_title`, `created_at`, `status`, `type` and `updated_at`.

Two of them, `actor` (the member) and `status` (how far the member got), are nested objects. `badge_issued_at` and `course_title` can be null. Aiko should also expect rows to vanish, because an enrollment can leave the list without notice, for example when a member leaves the organization.